**`output_file_too_large` and `file_not_found`**

`output_file_too_large` and `file_not_found` are error codes of the Claude API code execution tool that each belong to a single sub-tool. `output_file_too_large` comes from `bash_code_execution`, the sub-tool that runs shell commands, and means the command's output exceeded the maximum size. `file_not_found` comes from `text_editor_code_execution`, the sub-tool that views, creates and edits files, and means the file doesn't exist for a view or edit operation. Both are values of the `error_code` field.